Sign in with Claude (beta) also works with connectors. If a developer manages a Verified connector, people can create an account with the developer's service at the same time as they connect that connector to Claude. Linking the connector and testing sign-up both start in the Claude Console: the developer opens the OAuth app and goes to Settings > Connectors.